The `Anthropic` NuGet package, which is the official C# SDK for the Claude API, contains internals that are technically public yet neither intended nor documented for external use. These internals are an exception to the package's general adherence to Semantic Versioning (SemVer): a backward-incompatible change to them may be released as a minor version. Application code built on such internals can therefore break on a minor upgrade, with no new major version number to signal the change.